The treasurer of a community sports club has to show the committee how the last quarter went: whether the club came out ahead, what it owns and owes, how cash moved, and how long bills have been outstanding. The committee also wants the previous quarter alongside. The club's accounts are in Zoho Books.

The Zoho Books plugin for Claude addresses this with a feature that its Claude marketplace listing calls "Get your key reports". The listing names four reports that a user can ask for: Profit and Loss, Balance Sheet, Cash Flow, and Aging. Each can be requested for any period, and the reports can be compared across periods. With Zoho Books connected to Claude, the treasurer would ask in the chat for the reports for the last quarter and for a comparison with the quarter before it.